A Claude Code configuration profile on macOS, or the `Settings` registry value under `HKLM\SOFTWARE\Policies\ClaudeCode` on Windows, affects how Claude Code treats managed settings files on the same machine. When either one is present, Claude Code by default ignores most keys in `managed-settings.json` and in the `managed-settings.d` folder. An administrator adding a key to Claude Code managed settings on such a machine puts it in the profile or the registry value. The exception is when the guide for Claude Desktop on third-party (3P) that asks for the key rules those out.